Priya maintains a scheduling backend that talks to Zoom, and this morning it started refusing calls with an authorization error. She wants to know whether she is chasing something rare or something ordinary before she digs through logs.

The Zoom plugin, a partner-built Claude plugin in Anthropic's knowledge-work-plugins GitHub repository, includes a use-case guide in its general skill titled "Token and Scope Troubleshooting." A token is the credential an app presents to Zoom, and scopes are the permissions attached to it. The guide calls token and scope errors the most common failure mode across Zoom REST API integrations and SDK backends. For Priya, that makes it a sensible first stop. The guide lives at `partner-built/zoom-plugin/skills/general/use-cases/token-and-scope-troubleshooting.md` and gives a five-step triage checklist followed by common fix patterns.